**A helper working in the main folder despite its definition**

Sofia put an `isolation` value in the frontmatter of her custom refactoring helper in Claude Code. In an interactive session with agent teams enabled, she finds the helper operating in her main project folder anyway.

The cause is naming. With agent teams enabled, Claude can pass a `name` parameter on the Agent tool call that starts a subagent, a delegated assistant. In an interactive session, a subagent that Claude spawns from the main conversation with a `name` launches as a teammate instead.

Two cases avoid this: the call is a fork, or the call itself passes `isolation`. An `isolation` value in the subagent's frontmatter, which is what Sofia set, doesn't prevent it. The teammate then runs in the main session's working directory, which explains what she saw.